# Testing a telemetry destination in the Claude API

The beta organization part of the Claude API includes an endpoint for checking whether a registered telemetry destination is accepting data. It is called Test a Telemetry Destination, and its route is:

```
POST /v1/organizations/telemetry_destinations/{destination_id}/test
```

The only path parameter is `destination_id`, a string that identifies the destination under test. Destination IDs begin with the prefix `tdst_`.

When the endpoint is called, Anthropic sends a single test span to the destination. The span is named `anthropic.test`, and it travels with the headers that were registered for that destination. Delivery is attempted exactly once, with no retries, and the API then reports how the destination answered.

That report arrives as a `BetaTelemetryDestinationTestResponse` object with two fields. The `type` field holds the fixed value `"telemetry_destination_test"`, and the `result` field describes the outcome. A `result` whose own `type` is `success` is a `BetaTelemetryDestinationTestSuccess` object, and it means that the destination replied to the test span with a 2xx status. A passing test produces this body:

```json
{
  "result": {
    "type": "success"
  },
  "type": "telemetry_destination_test"
}
```

Note the two `type` fields at different levels. The outer one names the kind of object that was returned, and the inner one, under `result`, carries the verdict.

A test leaves the destination as it found it. The destination's configuration is not modified, and neither its `state` nor its `delivery_health` changes as a consequence of the call, whichever way the test turns out.